`/init` is a Claude Code command that generates a starting CLAUDE.md, the file of persistent project instructions. Claude analyzes your codebase and creates a file with the build commands, test instructions and project conventions it discovers.

```
/init
```

If a CLAUDE.md already exists, the command suggests improvements and does not overwrite it. Refine the result afterward with instructions Claude wouldn't discover on its own.